**Timeline: Qonto's AI agents, from build to stated ambition**

Qonto is a banking and bookkeeping platform used by businesses in eight European markets. This sequence follows the Claude customer case study about the agents that its AI Lab built on Claude.

**November 2025.** The project began.

**Six weeks later.** The first agent was released, with several thousand beta customers.

**In use: large transfers.** Customers delegated more money than the team had guessed they might. Sophie Cornay, Business Unit Manager of the AI Lab, said: "We were quite surprised to see transfers of 100,000 euros with agents. We were thinking maybe people would start with a very low amount, and no: when they trust, they just do it." The customer keeps the final approval by design.

**In use: large batches.** The operator agent, which handles high-frequency admin such as invoicing, was tested at volume by a customer who manages 500-plus invoices a month for 550 clients. He gave it his whole billing file, and it produced the batch in one shot.

**At the time of the case study.** That same customer was weighing whether to move his entire client base to Qonto.

**Medium term, as an ambition.** Cornay described the next step as "moving to proactivity." Instead of the user opening the app to perform tasks, Qonto would pull the user in when their attention is required or when there is an alert. According to Cornay, Qonto believes that going into the app to perform tasks may at some point disappear.